# Worked example: reading limits, settings and activity for an organization

An administrator wants one function that gathers rate limits, compliance settings and analytics through the Anthropic Python SDK. In the code, `client` is the SDK client, and each `*_params` argument is a dictionary of keyword arguments for the method it is passed to.

```python
def overview(client, workspace_id, org_params, ws_params, summary_params, user_params):
    org = client.organization
    return {
        "org_limits": org.rate_limits.list(**org_params),
        "workspace_limits": org.workspaces.rate_limits.list(workspace_id, **ws_params),
        "compliance": org.compliance_settings.retrieve(),
        "summaries": org.analytics.summaries.list(**summary_params),
        "users": org.analytics.users.list(**user_params),
    }
```

The function sends five GET requests:

1. /v1/organizations/rate_limits returns `SyncPageCursor[OrganizationRateLimit]`.
2. /v1/organizations/workspaces/{workspace_id}/rate_limits returns `SyncPageCursor[WorkspaceRateLimit]`.
3. /v1/organizations/compliance_settings returns `OrganizationComplianceSettings`, and `retrieve()` is called with no arguments.
4. /v1/organizations/analytics/summaries returns `SyncPageCursor[AnalyticsSingleDayActivitySummary]`.
5. /v1/organizations/analytics/users returns `SyncPageCursor[AnalyticsUserActivity]`.

Suppose the administrator next wants to change some of these values. Compliance settings are changed with `client.organization.compliance_settings.update(**params)`, a POST to /v1/organizations/compliance_settings that again returns `OrganizationComplianceSettings`. A workspace's rate limit is changed with `client.organization.workspaces.rate_limits.update(rate_limit_id, *, workspace_id, **params)`, which posts to /v1/organizations/workspaces/{workspace_id}/rate_limits/{rate_limit_id}, requires `workspace_id` by name and returns a `WorkspaceRateLimit`. Organization rate limits have no such method, since `list` is all that `client.organization.rate_limits` provides.